Searching for a setter that names a function, the author of a Java bowling-league app finds none. The goal is modest: let Claude add the scores of two games, and tell it what the function and each input mean.

In the Java SDK's tool runner (beta), which runs tools on Claude's behalf, no name or schema is written out. The input class supplies them. Its name is snake-cased, so `CalculateSum` becomes the tool `calculate_sum`. The text in `@JsonClassDescription` becomes the tool's `description`, and the `@JsonPropertyDescription` on each public field becomes that property's `description`. Both annotations are imported from `com.fasterxml.jackson.annotation`.

```java
import com.fasterxml.jackson.annotation.JsonClassDescription;
import com.fasterxml.jackson.annotation.JsonPropertyDescription;

@JsonClassDescription("Add two numbers together")
static class CalculateSum {
    @JsonPropertyDescription("First number")
    public double a;

    @JsonPropertyDescription("Second number")
    public double b;
}
```

The class is then passed to `BetaRunnableTool.of(CalculateSum.class, ...)` along with the function that does the addition.